Portfolio monitoring is one of the financial workflows that Claude for Financial Services supports. It consists of three tasks: tracking performance metrics, comparing actual results to budgets and creating standardized reporting. It sits alongside the other supported workflows, which are research and due diligence assistance, financial modeling and investment documentation.